**`defaultEnabled: false` for Claude Code plugins**

`defaultEnabled: false` is a setting that can appear in a Claude Code plugin's manifest or in its marketplace entry:

```
defaultEnabled: false
```

With it set, installing the plugin doesn't enable the plugin, provided you haven't enabled it yourself. Without it, installation and enabling happen together: installing a Claude Code plugin also enables it.